Customer-inquiry-intake, a skill in Anthropic's Claude for Manufacturing plugin, stops at three outputs: the registers of missing and ambiguous requirements, the questions for the customer, and the bid/no-bid recommendation. It cites the actual-cost evidence behind the score (work order, date, outcome) and nothing more. Machine hours, setup or cycle times, per-operation work content, comparables analysis and costing are left to the `quote-build` skill after Gate 3, a later gate in the workflow. An hours figure written at intake would be a second, unlabelled estimate of the same job.